**Decision guide: choosing an installation method for the `ant` CLI**

The `ant` CLI, which calls the Claude API from a terminal, can be installed in three ways. Your operating system and tooling decide which one fits.

**You are on Linux, or on macOS and want a single script.** Use the curl installer. Updating later means running this same command again.

```bash
curl -fsSL https://platform.claude.com/install/ant.sh | sh
```

**You are on macOS and manage tools with Homebrew.** Install from Anthropic's tap:

```bash
brew install anthropics/tap/ant
```

**You are on Windows.** The CLI can be installed inside Windows Subsystem for Linux (WSL) using the curl command above. If you also sign in there, keep your code running in WSL so that it can locate that sign-in.

**You need one particular release.** Pick a version from the GitHub releases page at github.com/anthropics/anthropic-cli/releases and pass it to the curl installer:

```bash
curl -fsSL https://platform.claude.com/install/ant.sh | sh -s 2.24.0
```

**You want to build from source.** This route needs Go 1.26.11 or later:

```bash
go install github.com/anthropics/anthropic-cli/v2/cmd/ant@latest
```

Go writes the binary to `$(go env GOPATH)/bin`. When that directory is missing from `PATH`, add it:

```bash
export PATH="$PATH:$(go env GOPATH)/bin"
```

Whichever route you take, `ant --version` checks the result.